Priyanka is writing an internal admin tool that shows her company's Claude configuration on one screen and lets an administrator edit it. She has reached the panel for the organization's compliance options and needs to know which calls read and write them.

The Claude API's beta Organization endpoints expose an organization's Compliance Settings on a single path, with the HTTP method deciding the action. Get Compliance Settings retrieves them:

```
GET /v1/organizations/compliance_settings
```

Update Compliance Settings changes them:

```
POST /v1/organizations/compliance_settings
```

Her tool sends the `GET` when the panel loads, so that the screen shows the organization's current Compliance Settings. When the administrator saves an edit, the tool sends the `POST`. There is no ID segment in the path, because the settings belong to the organization and both calls address the same resource.